Usage aggregated by individual user, by surface, or across the whole organization: those are the three views an enterprise administrator can get for Claude for M365, the Claude add-ins for Excel, PowerPoint, Word, and Outlook. All three come from the Claude Enterprise Analytics API. This holds when users sign in directly with their Claude accounts. An organization connecting through Amazon Bedrock, Google Cloud Vertex AI, Microsoft Foundry, or an LLM gateway looks to its cloud provider's billing console and gateway logging for usage.